`/review-contract`, the contract review skill in Anthropic's legal plugin, names four common problems in limitation of liability clauses. The first is a cap set at a fraction of fees paid, such as "fees paid in the prior 3 months" on a low-value contract. The second is asymmetric carveouts (exceptions to the cap) that favor the drafter. The third is carveouts so broad they effectively eliminate the cap, for example "any breach of Section X" where Section X covers most obligations. The fourth is no consequential damages exclusion for one party's breaches.